A student who finishes setting up Anthropic's law-student plugin is meant to be told that their practice profile, the configuration file written from their setup answers, keeps improving as they use the plugins. Claude is directed to deliver that message after the profile has been written, in a closing note titled "Your practice profile learns." The instruction comes from the cold-start-interview skill, which lives in the claude-for-legal repository on GitHub.